Paying full price on every one of several simultaneous Claude API calls, despite matching prefixes and correct `cache_control` markers, points to a timing problem and not a prompt problem. Requests sent together cannot read a cache entry that their siblings are still writing. An entry opens for reads only after the first response has begun to stream. This rule is the concurrent-request timing behavior of Claude prompt caching.